The quarterly summary for a dental supply distributor overstates refusals of tool requests in Claude Enterprise, and some rows match no known connector. Both errors trace to one Activity Feed entry, `admin_connector_request_resolved`.

First, it doesn't say when a block, which bars a connector from member requests, was set or removed. Setting a block records `dismissed`, the same `decision` as a denial. Removing one on its own records `approved` with a `resolved_count` of `0`. Current blocks are available from the Connectors API at `GET /v1/organizations/connector_request_blocks`.

Second, `mcp_server_id` identifies the directory connector that the request was for. It isn't a connector's `id`, so it shouldn't be matched to one, and a decision made in claude.ai can carry an older identifier.

The Connectors API is a Claude Enterprise beta, unavailable with HIPAA readiness enabled, and needs `anthropic-beta: ce-connectors-2026-09-16` on each request.